The MCP Governance Working Group has two stated aspirations beyond its current work for the Model Context Protocol (MCP) project. Over time, it hopes to evolve into a standing consultation forum for contested governance decisions. In the longer term, it hopes to support representative community participation in the broader MCP organization. Neither is a role that the group holds now; both describe where it wants to go.